On a flashcard website, the answer box shows a bare "C" where the developer expected a whole phrase. His request to Claude Opus 4.5 ended with an `assistant` message containing `The answer is (`, and he assumed the reply would repeat it.

The Claude Messages API treats that last `assistant` message as a prefill, and the response carries only what Claude wrote after it. The application rebuilds the full text by joining the two pieces. In Python:

```python
prefill = "The answer is ("
message = anthropic.Anthropic().messages.create(
    model="claude-opus-4-5-20251101",
    max_tokens=1,
    messages=[
        {
            "role": "user",
            "content": "What is Latin for ant? (A) Apoidea, (B) Rhopalocera, (C) Formicidae",
        },
        {"role": "assistant", "content": prefill},
    ],
)
text = next(block.text for block in message.content if block.type == "text")
print(prefill + text)
```

With `text` equal to `C`, this prints `The answer is (C`. Prefills work only on Claude 4.5 and earlier models that aren't retired on the platform in use.